One persistent robocaller has been ringing desk after desk at an accounting office, and the helpdesk technician wants a single button that stops the number for everybody on Zoom Phone. The matching API endpoint is "Mark a phone number as blocked for all extensions", in the Inbound Blocked List group. The granular OAuth scopes reference in the partner-built Zoom plugin, kept in the anthropics/knowledge-work-plugins repository, gives the permission string that the endpoint needs:

```
phone:update:inbound_blocked_for_all:admin
phone:update:inbound_blocked_for_all:master
```

The scope comes in those two variants, `:admin` and `:master`. Its action is `update`, and its resource is `inbound_blocked_for_all`. That makes it separate from the scopes for block rules, such as `phone:write:inbound_block_rule:admin` for adding an account's rule or `phone:write:extension_inbound_block_rule` for adding an extension's rule. The technician's button calls the blocked-for-all endpoint, so the app requests one of the two scopes shown above.